To pass a tasting note from a quality-control agent to a blending agent, a coffee roaster's developer pauses 20 seconds and assumes it has arrived. Sometimes it hasn't.

Both agents are Claude Managed Agents (beta) sessions in separate self-hosted sandboxes, sharing one memory store. A change reaches another running session only after both sessions have synced, so no fixed pause is reliable.

Idle sessions explain the misses. When a session goes idle, an SDK worker (`EnvironmentWorker` in Python, TypeScript, or Go) uploads changed files right away, but it downloads nothing and deletes nothing. The tasting note may be in the store while the idle blending session still lacks it. Without tool calls, that session syncs nothing more until its final sync. It receives the note when a sandbox tool call finishes after the sync interval (15 seconds by default) has passed.